**Q: Could someone show me a before and after of turning a question into an instruction for Claude? I learn better from examples.**

Here is the pair that Anthropic's "Building with the Claude API" course uses to illustrate a direct prompt.

Weaker, phrased as a question:

```
I was reading about renewable energy and geothermal energy sounds neat. What countries use it?
```

Better, phrased as an instruction:

```
Identify three countries that use geothermal energy. Include generation stats for each.
```

The second prompt starts with an action verb, "Identify," and drops the personal lead-in about reading. It also tells Claude how many countries to name and asks for generation stats on each one, two details that the question leaves open.